`shared/preserved-thinking-migration/drop_block_probe.py` is the measuring instrument for preserved-thinking breaks, the cases where a Claude API model like Claude Haiku 5.5 loses reasoning because an earlier part of the conversation was edited. It replays a captured conversation with the controls turned on and records what the API dropped and why, at the turn level and at the conversation level. The script is Python 3 without dependencies. Credentials are required only for its live modes, and it never prints them.